# Briefing for a storage owner: what arrives, who writes it and how long it stays

If you manage the AWS account behind a Claude Platform workspace, this briefing covers what your Amazon S3 bucket holds once the workspace sends Transcripts and Safety Cases to it. The feature belongs to Enterprise Frontier Safeguards (EFS), which is in beta. Its customer-owned storage keeps a workspace's Sealed Safety Data in a bucket in your own cloud account.

**How delivery gets turned on.** Someone first verifies that the bucket can receive Transcripts and Safety Cases, and then selects it for the workspace. Expect both kinds of data, because EFS sends them to the same bucket and doesn't let you take one alone.

**Which bucket.** The selection is made on the workspace's Data retention page in the Claude Console (platform.claude.com/data-controls/retention). The bucket chosen under **Safety Case and Transcript storage** should be the one chosen under **Sealed Safety Data storage**. A colleague who picks a separate bucket may see the save go through, yet that bucket might not receive the files.

**What you will see in a listing.**

- `transcripts/` holds Transcripts, written by Anthropic.
- `review-cases/`, `review-summaries/` and `review-notices/` hold Safety Case files, also written by Anthropic.
- `review-responses/` holds your team's responses. Your team writes them, and none of Anthropic's roles can write, change or delete them.

**Why older files disappear.** The setup file, which the **Connect storage** dialog provides, includes lifecycle rules. They expire every one of these files, your team's responses included, once the number of days set for each has passed.